**Three kinds of pictures, one real-estate app**

*We have phone photos that users submit once, listing photos already hosted online, and a floor-plan legend that goes into nearly every Claude API call. Same method for all?*

Match the image source to each case. A one-off photo can go in as base64, which embeds the encoded image in the request body. The hosted listing photos suit a URL source, a reference to an image that is online. The legend is the case for the Files API: upload it once and reference the returned `file_id` as many times as you need.

Check your platform first, though. Amazon Bedrock and Claude Models on Google Cloud (Google managed) offer only base64-encoded sources, so all three kinds of picture would have to be base64 there.